**Worked Example: Reviewing Entity-Level Controls Before SOX 404 Testing**

Suppose a controller is preparing for SOX 404 testing, the assessment of internal controls over financial reporting, and follows the audit-support skill from Anthropic's finance plugin (knowledge-work-plugins repository). She begins with entity-level controls, the ones that work across the whole organization.

**Step 1: List the controls.** From the skill's examples she takes tone at the top and the code of conduct, the risk assessment process, the audit committee's oversight of financial reporting, and the internal audit function with its activities. She adds financial reporting competence, which covers staffing, training and qualifications, and the period-end financial reporting process, which covers close procedures and GAAP compliance reviews.

**Step 2: Consider a favorable result.** If the review finds these controls effective, the skill says they may reduce the extent of testing needed for process-level controls, the controls inside individual processes. The controller records this as a possible reduction, because the skill does not promise one.

**Step 3: Consider an unfavorable result.** If the review instead finds that the audit committee's oversight is ineffective, the picture changes. The skill describes ineffective entity-level controls as strong indicators of a material weakness, especially where audit committee oversight or tone at the top is concerned. A material weakness means there is a reasonable possibility that a material misstatement of the financial statements will not be prevented or detected on a timely basis.

**Step 4: Send the work for review.** Because the skill does not provide audit or legal advice and calls for review by qualified financial professionals, the controller passes her workpapers and assessment on for that review.